Five stages describe how a Zoom Video SDK session runs in Flutter. First comes init, followed by joinSession, then media/control, then leave, and last of all cleanup. Leaving the session is therefore not the final step, since cleanup follows it. Written as a single line, the order is:

```
init -> joinSession -> media/control -> leave -> cleanup
```

This lifecycle is the one given by zoom-video-sdk-flutter, a skill in the partner-built Zoom plugin for Claude in anthropics/knowledge-work-plugins.